**Troubleshooting: "My Claude assistant covers one topic, so why would it be promptable?"**

*Symptom.* You built an assistant on Claude Platform for one field, or for a customer's company documents. You assumed that a narrow subject made it a non-promptable offering, the class for products with limited instructions or output. A review against the promptable and non-promptable classification suggests otherwise.

*Cause.* Topic focus alone does not limit output. A domain or company-data assistant is promptable if end customers ask in their own words and get Claude's answers as written. That holds even when it handles a single field or only their company's documents. The same reasoning applies to a general-purpose assistant: when customers can ask anything and read Claude's answers as written, it is promptable, including when it was built for one profession.

*Check.* A domain or company-data assistant is non-promptable only if all three of these are true:

1. It answers solely from sources that you control.
2. It checks each reply against those sources.
3. It declines everything else.

For a support assistant, try a request outside your help content. If end customers can also get it to write code or an essay, it is promptable. If it answers only from your help content and turns down the rest, it is non-promptable.

*A passing example.* An airline support assistant takes questions in the passenger's own words, yet is non-promptable because its output is limited. Flight data, airline policies, and the passenger's bookings are its only sources. Each answer is compared with them before the passenger sees it, and unrelated requests are declined.